After two weeks on hold, the product-description agent of a furniture marketplace is ready to return, and its sessions hold drafts that nobody wants cleaned up. A developer proposes sending each session a dummy chat message so that it looks active.

A self-hosted Claude Managed Agents server has a direct way to reset a session's idle time. An administrator sends an update session request with no changes to each session that is idle or `paused`. The step is needed because idle time can keep counting during a pause, and a session past its limit can lose `/workspace` soon after the unpause.

For a paused agent, the order is fixed. Wait until the agent's status has moved from `pausing` to `paused`, send the no-change updates just before unpausing, and then send the unpause request.